**Questions and Answers: Instrumentl's Tools in the Claude Marketplace**

*How many tools does the Instrumentl integration offer, and what are they called?*

There are six. The Claude marketplace page for Instrumentl lists `get_current_account`, `get_grant`, `get_match`, `list_grants`, `list_project_matches` and `list_projects`.

*How do the tool names group by subject?*

Sorting the names by the noun that each contains gives this arrangement:

| Noun in the name | `get_` tool | `list_` tool |
|---|---|---|
| Account | `get_current_account` | none |
| Grant | `get_grant` | `list_grants` |
| Match | `get_match` | `list_project_matches` |
| Project | none | `list_projects` |

Grants and matches each appear in both a `get_` name and a `list_` name, and `list_project_matches` mentions projects as well as matches.

*Who is the integration meant for?*

Nonprofits are the stated audience. The marketplace entry introduces itself as an Instrumentl integration for nonprofits, and its tagline is "Find, evaluate, and manage your grants."

*What does the listing say that Instrumentl does inside Claude?*

According to its own description, the integration makes Instrumentl a native part of a user's AI workflow. The listing calls it "an intelligent partner" and says that it helps users find grants, win them and manage them faster, with that work taking place directly in Claude.

*Where is the listing found?*

The address is claude.com/marketplace/plugins/instrumentl, where an "Add to Claude" link accompanies the description and the six tool names.